The instruction folder that Claude used for patch notes disappeared overnight from a game studio's workspace, and nobody remembers removing it. The developer wants a history to consult the next time this happens, without building a logging wrapper around every script.

The folder was an Agent Skill, and the Compliance API provides that history. While it is on for an organization, its Activity Feed records the creation and deletion of Skills and Skill versions. Coverage includes changes made from the Claude Console, a CLI sign-in, or a Developer API key.

Timing matters. Operations that happen while the Compliance API is off aren't recorded and can't be recovered. If the studio had it off last night, turning it on now won't explain that deletion. It has to be set up before anyone relies on the audit trail.